Healthy recipes drawn from a photo of a person's refrigerator and pantry, using only what is on hand, began as a prototype by someone who is not on an engineering team. She is a Director of Research and Nutrition, and engineers moved her work into production within days. Anthropic's case study uses the feature to illustrate a wider practice in which non-engineers build with Claude independently and then pass working ideas along for shipping. The organization is Mid-Ohio Food Collective, maker of the FreshTrak platform.